**A cache that stops matching partway through a session**

Consider a coding agent on Claude Fable 5.1 that rewrites its system prompt halfway through a session. The prompt cache becomes invalid from that change forward. The same loss follows when the harness replaces older turns with a summary in place, or inserts a reminder for one turn and then takes it out. These edits carry a second cost in the Claude API: thinking blocks that come after the change no longer have an unchanged history before them, so they fail the thinking-block prefix check.